**I assumed the Ideals plugin for Claude is just a search box for documents in the data room. Is that all it does?**

No, searching is only one part of it. The Ideals plugin's Claude marketplace listing presents it as a way to run an Ideals data room from Claude through natural conversation. The tasks it names are building project structures, managing users, searching and summarising documents, tracking project activity, "and more." The listing also makes two promises about how this works: you do it without switching tools, and with "no compromises on security." Both of those promises are the listing's own claims. In practice, the description means that organising folders or handling who is in the project sits alongside document search, all done by talking to Claude.